A seed cooperative tracks Claude spend by field trial, and its script registers every trial code before labeling a claude.ai project. Some of those registrations are unnecessary.

With project tags, the category is a tag key. A value has to be added to the tag key's list only when the key takes listed values alone (`allow_any_value` is `false`) and the value isn't there yet. In that case, the Python SDK call takes the tag key's ID and adds one value per request:

```python
client = anthropic.Anthropic()

tag_value = client.beta.organization.apps.project_tag_keys.values.create(
    "tkey_011CApj74oBi3YEPAowfXi4W",
    value="CC-4410",
)

print(tag_value.value)
```

Everyone in the organization can see tag key names and values, so sensitive information must be kept out of both. The Admin API for project tags is in beta for eligible Claude Enterprise organizations, and this request needs the `write:project_tags` scope.